# Troubleshooting: a Claude Code policy hook did not check a change

This entry covers a `PostToolUse` hook (a command that Claude Code runs after a matching action) with the matcher `Edit|Write`, modeled on `api-policy.sh` from Claude Academy. The hook runs `scripts/check-endpoints.sh` on endpoint files in `claims-api/routes/`.

## Symptom: Claude is told that an edit was not checked

Claude receives "API policy hook: jq is missing or failed, so this edit was not checked."

**Cause.** The hook learns which file changed by using jq to extract `.tool_input.file_path`. Without a working jq it has no path to test, so it prints this warning to stderr and exits with code 2:

```bash
file=$(jq -er '.tool_input.file_path') || {
  echo "API policy hook: jq is missing or failed, so this edit was not checked." >&2
  exit 2
}
```

**Fix.** The hook needs jq, so make sure that jq is present and working where the hook runs. Treat the edit that produced the warning as unchecked.

## Symptom: a violation is on the branch and the hook never ran

**Cause.** A shell command may have rewritten the file. A hook matched to `Edit|Write` does not fire in that case.

**Fix.** Run the identical script on every pull request, and mark the job as a required check in branch protection:

```yaml
name: API policy
on: pull_request
jobs:
  check-endpoints:          # a required check in branch protection
    runs-on: ubuntu-latest
    steps:
      - uses: actions/checkout@v4
      - run: scripts/check-endpoints.sh claims-api/routes/*.py
```

The workflow checks out the code and passes all Python files in `claims-api/routes/` to the script, whereas the hook passes only the file that was just edited.